**I DM'd @Claude to try out our new Claude Tag gateway and got a 403. Is my gateway misconfigured?**

Read the reason that came with the 403. If it starts with `request blocked: federated connections work only in agent sessions`, the cause is where you tested from.

A direct message with `@Claude` is a personal session, which runs under a person's own account. Federated connections, gateways included, work only in agent sessions, such as a Slack channel, where Claude has its own agent identity. A test from a DM won't work however the gateway is set up. Go to a Slack channel where the connection applies, start a new thread, and repeat the request there.